**Risk register: Claude API jobs sent from a site with an unstable link**

A field office generates long reports with the Messages API over a connection that drops several times a day. Each entry pairs a risk with the platform feature that addresses it.

**Risk A: the link breaks before the answer arrives.**
Mitigation: submit the reports through the Message Batches API. The office polls for results, so an uninterrupted connection is not required.

**Risk B: a quiet connection is closed as idle.**
Mitigation: TCP keep-alive. The Anthropic SDK sets this socket option already. The office's older tool calls the API directly, so its maintainers must set a TCP socket keep-alive themselves.
Residual risk: keep-alive can reduce the impact of idle timeouts on some networks, which falls short of a guarantee.

**Risk C: someone sends an oversized non-streaming request.**
Mitigation: the Anthropic SDK validates that non-streaming Messages API requests are not expected to exceed a 10-minute timeout.
Residual risk: this check belongs to the SDK, so the direct integration does not have it.

**Risk D: a request reaches the server's own time limit.**
Mitigation: enable Resumable Messages, which are in beta. A request that hits the limit then returns HTTP 200 with `stop_reason: "server_timeout"`, where it would otherwise have ended in a `timeout_error`.
Residual risk: the feature has exceptions. The 200 status also means that code looking only for error responses will miss the event, so the handler has to inspect `stop_reason`.